**Reading the results of Remove Slack Channel in the Claude Tag API (Python)**

Remove Slack Channel is the Claude Tag API operation that deletes a Slack channel's data from Claude Tag. It carries out the removal that an organization owner can make in claude.ai, and it is irreversible. The API is a beta limited to Claude Enterprise organizations, identified by the beta header `experimental-claude-tag-2026-10-21`.

The Python SDK call takes the channel's `slch_` ID. Put the Enterprise Admin API key in `ANTHROPIC_API_KEY` before running it.

```python
import anthropic

client = anthropic.Anthropic()

deleted = client.beta.organization.claude_tag.slack_channels.delete(
    "slch_011CZkZmRt4vNq8sHbYw2KdX"
)

print(deleted.slack_channel_id)
```

The API usually refuses the request while Claude is on in the channel, so Claude is normally turned off there beforehand.

| Result | When it appears | How to treat it |
|---|---|---|
| Object with `"type": "slack_channel_deleted"` | The removal succeeded | `slack_channel_id` and `id` both hold the removed channel's `slch_` ID |
| `400` | The removal request returns it | Check the channel removal rules, found among the Claude Tag channel and workspace rules |
| `404` | A request uses the ID of a channel that was removed | Expected from the removal onward |

For the call above, success prints `slch_011CZkZmRt4vNq8sHbYw2KdX`, and reading the `id` field of the response gives the identical value.

Neither the success object nor a later `404` shows that all deletion has finished. The channel's settings and Bundle attachments disappear immediately, while the remaining data covered by the removal is deleted in the background.